A request for a custom UI around a real Zoom meeting belongs to the Meeting SDK web component-view skill, `meeting-sdk/web/component-view/SKILL.md`, in the partner-built Zoom plugin for Claude. A request for a custom video session, as opposed to an embedded Zoom meeting, stays with the Zoom Video SDK for Web. This routing rule is written into the plugin's `video-sdk/web` skill, which handles only the second kind of request and sends Claude to the component-view skill for the first.